**The team-chat skill's advice on OAuth in browser demos**

The team-chat skill of the partner-built Zoom plugin, in Anthropic's knowledge-work-plugins repository, advises that browser demos complete OAuth end-to-end in the app. It gives the sequence as state verify -> callback -> code exchange -> token store. The reason that the skill gives for keeping the whole flow inside the app is to avoid copy/paste mistakes.